Storing a conversation on the server and caching its prompt are separate things on the Claude Messages API. A message thread (beta, header `message-threads-2026-08-12`) does the first; the second you have to request. For per-turn caching, one request-level setting is repeated on each call of the thread, because it is a fixed field, and the API places it on the final cacheable block in that call's `messages`. Nothing gets cached while the whole conversation plus `system` and `tools` is below the minimum cacheable length. The setting is the top-level `cache_control`.